Hook output handling in Claude Code was improved in version 2.1.292: `<system-reminder>` tags written in a hook's output are escaped before they reach Claude. The same version made `claude plugin test` stricter. A failed `expect` inside a hook the test registered now fails the test instead of passing silently, and so does a stub answer that the engine refuses.